**`The cloud environments service returned...` in Claude Code**

Messages with this opening mean Claude Code asked for your cloud environments list and couldn't read the server's answer. It requests the list at several points, such as creating a cloud session from the CLI or running `/remote-env`. The three variants begin:

```text
The cloud environments service returned an empty response (HTTP 200 with no body).
The cloud environments service returned a response in an unexpected format (HTTP 200 with a non-JSON body).
The cloud environments service returned a response in an unexpected format (HTTP 200 without a usable environments list).
```

Before v2.1.236, a raw JavaScript TypeError appeared instead.